Field technicians use Camille's AI assistant on laptops with patchy connections. After a dropout, the assistant sometimes offers an action that the server removed earlier, even though it normally learns about such changes right away. She had deleted her periodic check as redundant.

The assistant relies on Model Context Protocol (MCP) notifications, messages that an MCP server sends to a subscribed MCP client when something changes. These notifications are best effort. There is no guarantee that every one will be sent or received, particularly across transport reconnects like the ones that her technicians experience. MCP clients should therefore also rely on polling to keep results fresh.

Camille keeps the `subscriptions/listen` stream from protocol version 2026-07-28 for quick updates and restores a periodic `tools/list` request. The poll picks up any tool change whose `notifications/tools/list_changed` message never arrived.